The vendor-check skill in Anthropic's Legal Productivity Plugin gives Claude two instructions about expiration when reporting on a vendor's agreements. Any agreement approaching expiration, defined as within 90 days, is to be highlighted prominently. Any agreement that has already expired but may still have surviving obligations, such as confidentiality or indemnification, is to be flagged.